**Feasibility check: copy-editing a 160,000-word novel in one request**

A publisher wants a Claude model to read a whole manuscript and return an edited version of about the same length. Two limits decide the matter: the context window (how many tokens the model can hold) and max output (how many it can write).

**Step 1: convert words to tokens.** The ratio depends on the tokenizer. Models before Claude Opus 4.7 fit about 750k words in 1M tokens, so the novel is near 213K tokens. The current tokenizer, introduced with Claude Opus 4.7, fits roughly 555k words (2.5M Unicode characters) in 1M tokens, which makes the novel about 288K tokens.

**Step 2: test the input.** Claude Haiku 4.5 has a 200K window, roughly 150k words, so the manuscript is too long. Claude Haiku 5.5, Claude Sonnet 5.6, Claude Opus 5.6 and Claude Fable 5.2 each have 1M.

**Step 3: test the output.** On the synchronous Messages API, Claude Haiku 4.5 stops at 64K tokens and those four models at 128K. None can return the full text that way.

**Step 4: consider batch.** The Message Batches API allows up to 300k output tokens with the beta header `output-300k-2026-03-24`, on these models only: Claude Haiku 5.5, Claude Opus 5.5, 5, 4.8, 4.7 and 4.6, and Claude Sonnet 5.5, 5 and 4.6. Claude Haiku 4.5 is absent.

**Step 5: price it.** Batch requests are 50% off. Claude Haiku 5.5 lists from $0.10 / $0.50 per million input / output tokens, and Claude Haiku 4.5 lists $1 / $5.

**Result.** Claude Haiku 5.5 in a batch fits by a thin margin on rough estimates. Claude Haiku 4.5 needs the book split into parts.